Marta builds guitar effects pedals in her spare room and has just finished laying out a new board in KiCad, the tool she uses for circuit design. Her next step is to place an order with a board maker, and she would like the design looked over before she does. The Claude marketplace on claude.com lists a plugin made for that moment, called PCB Checker for KiCad. A PCB is a printed circuit board, and the listing describes the plugin's job as checking "a KiCad PCB or schematic before you order the circuit board." It therefore covers both of Marta's files: the schematic, which is the circuit drawing, and the board itself. To install it, she opens the plugin's page at claude.com/marketplace/plugins/pcb-checker-for-kicad and selects "Add to Claude."